`IDENTITY MISMATCH` is the status Claude returns, under the Claude for Financial Advisors plugin's rules for CAIS's assistant CAISey, when CAISey lists households and either none or more than one matches the household Claude was handed. Claude asks nothing more and includes every household listed. The same status applies if CAISey asks again after one reply, because a read replies once in a thread and never twice. Each other household CAISey listed is named in `notes` as CAISey wrote it, for example "CAISey also listed: Isabel R. Vasquez."